A developer who wants Claude to open a file and change it, not merely describe what should be changed, needs a way for Claude to look at text files, create new ones and edit existing ones. The work might be fixing a bug in source code or improving some other text document. On the Claude API, the feature for this job is the text editor tool, whose schema is defined by Anthropic.